Sanitizing preview HTML falls to DOMPurify and displaying Claude's text output falls to react-markdown, both inside a React 18 client built with Vite. WebSocket traffic goes through `ws`, and TypeScript is executed by `tsx`, on a Node.js HTTP server that calls `query()` and converts SDK stream events into status updates. That server is `server.ts`, and the two halves together make up the Claude Agent SDK's AskUserQuestion HTML previews demo.